**Docker Compose and Kubernetes compared: loading the agent identity key**

A self-hosted Claude Managed Agents server needs a private signing key before it can issue the short-lived tokens that name its agents. After you create `agent-identity/signing-key.pem` and publish the public keys, the remaining work depends partly on the platform.

| Step | Docker Compose | Kubernetes |
|---|---|---|
| Place the key | If the archive has a `compose` directory, run `mv agent-identity compose/agent-identity` | Create the secret shown below |
| Attach it | In `docker-compose.yml`, remove the `cma-server` service's `volumes: *server_mounts` line and uncomment the `volumes:` block under it | In the server chart's values file, set `server.agentIdentity.secretName` to `cma-agent-identity` |
| Ownership | Run `sudo chown -R root:root agent-identity` in the directory that holds it, except on rootless Docker or Docker Desktop on macOS | No such step |
| Activate | Run `docker compose up -d` from the Compose file's directory, not a restart | Use the procedure for applying a change to the settings file |

```bash
kubectl -n cma-server create secret generic cma-agent-identity --from-file=agent-identity/signing-key.pem
```

Compose has one trap. After the edit, `cma-server` stops reading the `x-server-mounts` list, so anything you changed in that list must be changed in the uncommented block too.

Before activation, both platforms need the same settings file edit. Add the hostname of the receiver (the MCP server or gateway that checks tokens) to `mcp.allowed_hostnames`. Then add an `agent_identity` section holding `issuer`, `key_file: /run/cma-server/agent-identity/signing-key.pem`, and `direct.audiences`. Every entry in that list pairs an `audience`, one receiver's `https://` URL, with `urls`, the URL prefixes of MCP servers allowed to get a token for it.

Later changes that touch only the settings or key files follow the settings-change procedure, on Compose as well.